**Where do I create a tenant usage key in Claude for Government, and can I look the key up again later if I lose it?**

You can't look it up again, because the full key is shown only once. Copy it and store it somewhere safe before you click **Done**.

A tenant usage key (beta) reads usage and estimated cost across your tenant's organizations through the Analytics API. Once the **Tenant usage keys** setting is on under **Settings > Config**, create one in the tenant admin portal:

1. Go to **Settings > Admin API keys**.
2. Under **This key can read**, select **Usage and cost reports**.
3. Enter a name and click **Create key**.
4. Copy the key, store it, and then click **Done**.